Service accounts, workload identity federation, customer-managed encryption keys, rate limits, and compliance settings could be handled through non-beta Claude Admin API methods as of September 30, 2026. So could organization info, members, invites, workspaces, and API keys. The earlier `client.beta.organization` and `ant beta:organization` paths were still present in those SDK and CLI releases. The new paths drop the beta marker: `client.organization` in the SDKs and `ant organization` on the command line.